The `toolresult` event in the `@modelcontextprotocol/ext-apps` SDK delivers the tool result that mounted an MCP App widget, shortly after `connect()` resolves. In the supersession pattern, which keeps only the newest widget copy active in a Claude conversation, the widget opens a `BroadcastChannel` and broadcasts its server-minted election key if the event carries one. In this TypeScript, `app` is the widget's `App` instance and `announce()` is the widget's own function that broadcasts the key:

```ts
app.addEventListener("toolresult", (params) => {
  const sc = params.structuredContent as { createdAt?: number; seq?: number } | undefined;
  if (sc && Number.isFinite(sc.createdAt)) {
    announce();
  }
});

await app.connect();
```